A team running a customer support chat product offers tiers on Claude Opus 5.5 and Claude Sonnet 5.5. Supervisors can inject guidance or change effort during long threads, and the team needs per-action costs for both.

These figures come from Anthropic's October 2026 Messages API test: the prompt side of one request at list prices, on a 101,000-token conversation with the 5-minute prompt cache.

| Change | Claude Opus 5.5 | Claude Sonnet 5.5 |
| --- | --- | --- |
| System prompt edit | $0.50 | $0.25 |
| Mid-conversation system message | $0.020 | $0.010 |
| Top-level effort change | $0.41 | $0.20 |
| Per-message effort change | $0.020 | $0.010 |

The expensive rows rewrote cached tokens, and the cheap rows read them all. On either model, supervisor guidance is cheaper as a system message, and effort is cheaper changed per message.